**Q: Our department sorts exit tickets into three piles. Does Anthropic's differentiation skill do something similar for social studies, and does it say what belongs in each pile?**

It does both. The `k12-lesson-differentiation` skill requires the Formative Check section of the social studies teacher plan to include an exit ticket with explicit sort criteria under three labels: Got it, Almost there and Needs re-teaching. The criteria must state what a student has to produce or demonstrate for that lesson's standard, and generic bucket labels without lesson-specific criteria do not pass.

In the skill's example, a "Got it" student states a claim and cites two sources with sourcing reasoning. An "Almost there" student states a claim and cites evidence, but the sourcing reasoning is missing or generic. A "Needs re-teaching" student cannot state a claim independently or cites without attribution.